Some OpenTelemetry collectors accept traces on a custom path instead of `/v1/traces`. The Claude API supports them by letting a telemetry destination (beta) name a complete traces URL that is used verbatim, with no path added. That URL can have any path, but it cannot point to a different scheme, host or port than the destination's `endpoint_url`, and it otherwise follows that field's URL rules, up to 2,048 characters. The setting for it is `traces.endpoint_url`.